The Aptus.AI - NextOS connector, offered as a plugin in the Claude marketplace, does one part of a legal research task and leaves the other to the AI assistant it is connected to. Its listing states the split this way: "The connector retrieves and reports; your assistant draws the conclusions." Finding legal sources and reporting on them is the connector's work.